**Should my `cache_control` breakpoint stay before the advisor's block, to be safe?**

*I've been careful never to put one after an `advisor_tool_result`, in case it's special.*

There's no need for that caution. In the beta advisor tool on the Messages API, `advisor_tool_result` holds the guidance that the advisor model returns to the executor model, and it is cacheable like any other content block. A breakpoint placed after it in a later request hits. This holds whether your client received `text` or `encrypted_content`, because the executor's prompt always contains the plaintext advice.

Those breakpoints are executor-side caching. A second, independent layer caches the advisor's own transcript, and you enable it separately with the `caching` field on the advisor tool definition.